`generatePKCE()` is the Node.js function that the zoom-oauth skill in the partner-built Zoom plugin for Claude uses to create the two values needed for PKCE (Proof Key for Code Exchange). The verifier is 32 random bytes encoded as `base64url`, and the challenge is the SHA-256 hash of the verifier, digested as `base64url`:

```javascript
const crypto = require('crypto');

function generatePKCE() {
  const verifier = crypto.randomBytes(32).toString('base64url');
  const challenge = crypto.createHash('sha256').update(verifier).digest('base64url');
  return { verifier, challenge };
}
```